A graphic designer trades mock-ups with teammates over Webex and asks whether moving files is possible from within Claude or whether she would still need the Webex app for that. The Webex Suite MCP, which appears in the Claude marketplace as Webex for Claude, lists three tools, or named operations, for files:

```
webex-upload-file
webex-download-file
webex-share-file
```

The listing's messaging description states that a user can share or download files without opening Webex. Its tool list also includes `webex-manage-webhook`, alongside the tools for meetings, messages, spaces and Vidcast videos. So uploading, downloading and sharing each have their own tool among the 21 that the Webex for Claude listing names.